**Review exercise: true or false on the Claude bash tool**

Each statement concerns the bash tool of the Claude API, which lets Claude request shell commands that your application runs. Decide before reading the answer.

**1. You may name the tool `shell` if that suits your codebase.**
False. A definition has two required fields, `type` and `name`, and the name must be `bash`. With the Anthropic Python SDK, the argument to `client.messages.create` is:

```python
tools=[{"type": "bash_20250124", "name": "bash"}]
```

**2. Adding an `input_schema` lets you give the tool an extra field.**
False. You provide no `input_schema` at all. The schema is built into Claude's model and can't be modified.

**3. The API remembers your shell session between requests.**
False. The API is stateless, and no part of the session is carried from request to request. Your application determines the session's start, its lifetime and the moments when it restarts.

**4. Input of `{"restart": true}` requires a `tool_result`.**
True. Kill the shell process, launch a replacement, and return a `tool_result` that confirms the restart.

**5. A process running in the session survives that restart.**
False. The new session starts clean. Running processes are gone, along with the working directory and environment variables of the old shell.

**6. The tool is stable on cloud platforms as well as the Claude API.**
True. Stable status also holds on Microsoft Foundry, Claude Platform on AWS, Amazon Bedrock, Amazon Bedrock (bedrock-runtime), and Claude Models on Google Cloud in both its Anthropic managed and Google managed forms.